New to the team, Farah wants Claude to update a record in the company's tracker, but she has no idea whether Claude can get to it from the channel she is in. In Claude Tag, which lets teams work with Claude in workspace threads, an admin connects tools to a channel, such as a codebase, CRM, data warehouse or tracker. Once a tool is connected, Claude can read from it and act in it from the same thread. To see what Claude can reach at any time, Farah asks:

```
@Claude what tools can you use in this channel?
```

If the tracker isn't among them, connecting it to the channel is a job for her admin. Without connected tools, Claude works from the messages, files and discussion in the channel.